**I want two things from the agent toolset in Claude Managed Agents: the auto permission policy, and no web access. Can one Java builder chain express both?**

One chain covers it. On `BetaManagedAgentsAgentToolset20260401Params`, `defaultConfig` carries the permission policy, and two `addConfig` calls disable web fetch and web search individually. Hand the finished toolset to `.addTool(...)` on the beta `AgentCreateParams` builder of the Anthropic Java SDK:

```java
.addTool(BetaManagedAgentsAgentToolset20260401Params.builder()
    .defaultConfig(BetaManagedAgentsAgentToolsetDefaultConfigParams.builder()
        .permissionPolicy(BetaManagedAgentsAutoPolicy.builder().build())
        .build())
    .addConfig(BetaManagedAgentsWebFetchToolConfigParams.builder().enabled(false).build())
    .addConfig(BetaManagedAgentsWebSearchToolConfigParams.builder().enabled(false).build())
    .build())
```

Keep both `addConfig` lines, because each web tool has its own config class and its own `enabled(false)`. Set `enabled` to true on either one only when the job needs the web.